Chapter 06 of Anthropic's Enterprise AI Transformation Guide is titled "Your AI transformation starts today." Its central claim is that successful AI transformation begins with two things: an accurate assessment of what an organization can currently do, and a clear understanding of the path forward. The chapter advises organizations to evaluate their readiness honestly before they embark on their first few pilots, and it supplies a matrix for scoring that readiness across several critical dimensions.